A translation agency's internal console lets team leads edit what Claude works with in Slack: its instructions, repositories, plugins, credentials, and domain entries. Some saves fail with `400`, and the console shows "check your input" for all of them, which sends people hunting for typos.

Those five things belong to a Bundle in the Claude Tag API (beta, open to Claude Enterprise organizations only). A request to change any of them can return a Bundle error, always with status `400`. The console can tell the four apart through `error.details.error_code`:

- `bundle_on_call`: the Bundle belongs to the on-call setup, so change it in claude.ai.
- `bundle_attachment_not_supported`: the Bundle has an unsupported attachment.
- `cmek_operation_unsupported`: the organization uses customer-managed encryption keys (CMEK).
- `cmek_not_ruled_out`: the organization uses or may use CMEK.

For either CMEK code, the organization asks its Anthropic account team what it can change.